A research assistant built on Claude streams its report to analysts as it works. The developer is trying to shorten the whole job, and one candidate finishes sooner overall but leaves the screen blank longer at the start.

This is a case of two waits pulling apart. Whole-task time covers every model call and tool run until the task is finished. Time to first visible output is how long until the first text or tool call appears, after any thinking. A change that improves one can move the other the wrong way.

The `/claude-api latency-optimize` workflow assumes a worst acceptable value for the second wait the user watches: no worse than today. It states that as an assumption and carries on. Under this default, the candidate with the longer blank screen misses the bar, although it shortens the total.